**Q: I've looked at a few travel plugins before. My understanding is that eDreams in the Claude marketplace only searches flights, and I'd need something separate for accommodation. Correct?**

No, eDreams covers accommodation too. The plugin's listing in the Claude marketplace has a "Tools" heading, and it names two tools:

- `search_flights`
- `search_hotels`

The first is for flights and the second is for hotels, which matches the plugin's tagline, "Find flights and hotels." Those two are the complete list shown for eDreams. They also line up with the listing's description of the plugin, which says it helps you search and compare both flights and hotels in one place through a simple conversation.